**Why MCP needed a mix-up defense independent of client registration**

Model Context Protocol (MCP) clients register in different ways. The recommended approach, Client ID Metadata Documents, uses static documents that cannot list every issuer, so a separate `redirect_uri` for each issuer cannot be set up. Dynamic Client Registration could support per-issuer redirect URIs, but at high operational cost, and relying on it for security is undesirable. A defense against mix-up attacks that behaves the same under either approach was needed, so SEP-2468 (2026-03-25) dropped the per-issuer `redirect_uri` option and adopted the `iss` parameter of RFC 9207.